To get a shopping assistant for a fishing tackle store, a developer has been describing an agent architecture to Claude Code from memory, and each attempt comes out shaped differently. He wants the generated code to follow a known working design.

Claude for commerce, the open-source blueprint for shopping and merchant agents, ships with a Claude Code plugin for this job. The plugin reads the cloned repository as its reference and builds an agent against the store's own systems. He clones https://github.com/anthropics/commerce-agents and follows the installation instructions in the repository README.

The plugin has four commands: `/scaffold-commerce-agent`, `/add-commerce-flow`, `/author-commerce-evals`, and `/review-commerce-agent`. It also has six skills, covering the architecture, prompt caching, UI as tools, trust and safety, evals, and merchant operations, which load whenever a Claude Code conversation matches them. The blueprint is a reference implementation, not a supported product or hosted service.